After a profile shows where a Claude API application's tokens go, the next move is arithmetic and not editing. Every change that the profile makes applicable gets an upper bound on its saving, so that the candidates can be put in order before code changes start. An estimate must never look like a measurement in the resulting report. The upper bound given to each lever is its savings ceiling.